"How people check Claude's work", an Anthropic Education Report from September 2026, asked Claude Academy respondents in its survey module (n=95) to rate their own confidence on a 5-point scale. The mean was highest for knowing when to verify, at 3.9. Judging correctness fell in between, at 3.7, and judging completeness was lowest, at 3.5. These are self-ratings from a self-selected, experienced sample, and the report treats them as descriptive context.